**Why retrieve returns a memory's text but list, create, and update do not**

A developer working with memory stores through the Claude API on Amazon Bedrock (beta) may see `content` set to `null` after listing, creating, or updating memories, yet find the text present after calling Retrieve a Memory. A memory here is a text document inside a store. The difference comes from separate defaults: list, create, and update fall back to `basic`, whereas retrieve falls back to `full`. The optional query parameter that holds these defaults is `view`.